**Is a tunnel image supported? Ask which release shipped it**

An image version such as `v0.4.9` does not look like it clears a minimum of 3.0.0, but the image's own version is the wrong number to check. For Claude Enterprise MCP tunnels, find the release that includes the image and read that release's Helm chart version. When the chart version is 3.0.0 or later, Anthropic supports the release's images, which are `tunnel-client` and `tunnel-gateway`. This threshold rises only after Anthropic has given notice.